**`multi_file_format=zip`**

`multi_file_format=zip` applies to the Claude Compliance API endpoint that downloads one version of a Code Artifact:

```
GET /v1/compliance/apps/code/artifacts/{artifact_id}/versions/{version_id}
```

With it, a version that has more than one file comes back as a ZIP archive of its files. There is an exception: versions of a Claude Doc or a Claude Sheet, that is, an Artifact whose `artifact_type` is `claude_docs` or `claude_sheets`, are excluded from this ZIP behavior.